`response.Content` holds the output of a `client.Messages.New` call in the Claude API Go SDK, organized as content blocks. Calling `AsAny()` on a block exposes its concrete type, which a Go type switch can then match. In the case for `anthropic.TextBlock`, the matched variant has a `Text` field with the string to print.

```go
for _, block := range response.Content {
    switch variant := block.AsAny().(type) {
    case anthropic.TextBlock:
        fmt.Println(variant.Text)
    }
}
```